**Why git needs a saved sign-in during a /ship or /steward watch**

While Claude follows up on a pull request from your Claude Code session, a process called a watch, git may have to authenticate to the remote and be unable to prompt you. The remedy is a stored sign-in that git can pick up without a prompt, which you set up from another terminal opened in the same checkout. Two messages point to this problem: `terminal prompts disabled` and `Cannot prompt because user interactivity has been disabled`.